Hana is writing a small script to archive her team's recorded training sessions. A tool call handed her a link to the file, but when her script fetches that link on its own, the download is rejected as unauthorized.

The response is `401`, and it happens because resource URLs returned by the Zoom MCP server still require the bearer token, the access token presented with a request. The troubleshooting guide in the partner-built Zoom plugin for Claude covers this case under direct resource downloads. Receiving the URL from an authenticated tool call does not remove the need to authenticate the download.

Hana's script must include this header when it fetches the URL directly, with her own token in place of the placeholder:

```
Authorization: Bearer YOUR_TOKEN
```